**Conversation data with Claude Models on Google Cloud (Anthropic managed)**

Claude Models on Google Cloud (Anthropic managed) is the Claude API, operated by Anthropic and billed through Google Cloud. When Claude Desktop on 3P (third-party inference) is connected to this provider, the conversations that users have in the app are sent to Anthropic. Those conversations are governed by Anthropic's Commercial Terms of Service, available at https://www.anthropic.com/legal/commercial-terms.